The license of Claude for Foundation Models is Apache 2.0. Claude for Foundation Models is the beta Swift package that makes Claude available as a server-side language model in Apple's Foundation Models framework, and its source is in the `ClaudeForFoundationModels` repository on GitHub. The license covers the package. Requests that an app sends to the Claude API through it are billed to the developer's Anthropic account at standard API pricing.